**Reconciling usage: I tokenized the progress-update text we displayed from Claude, and the output we were billed for doesn't line up. What am I missing?**

The displayed text isn't what gets metered. With the Messages API beta `thinking-display-updates-2026-08-18` and `thinking.display` set to `"updates"`, the notes Claude writes between tool calls come back in thinking blocks, but the text in such a block is a summary of the note. Billing counts the note at its full length, as output tokens.

Visibility has no effect on the charge either. An update that your app never puts on screen is billed at the same full length as one you render. Base cost tracking on the response's usage fields, not on the summary strings in your interface.